**Q: I want to set up new Workspaces for my Anthropic organization from a script. Which Claude API call does that, and what headers does it list?**

Send a POST request to `/v1/organizations/workspaces`. This is the Create Workspace endpoint, part of the Claude API's beta organization API.

```
POST /v1/organizations/workspaces
```

The endpoint's header list has two entries, and both are optional. `anthropic-version` takes a string. `anthropic-beta` takes an array of beta values. The beta header matters if the request body includes `inference_data_privacy`, because that parameter requires `efs-2026-10-01` in `anthropic-beta`. The body needs at least a `name` for the new Workspace, and the response is a Workspace object whose `type` is `"workspace"` and which includes the new `id`.